Ravi audits his company's engineering environments. His homemade check compares the byte length of each startup script with last month's figure, and he has realized that a different script of identical length would slip past it.

The Claude Compliance API gives him a stronger signal. An `environment_updated` activity from `GET /v1/compliance/activities` reports a changed init script (the setup script in Claude Code) as an `init_script` entry with `previous_sha256` and `current_sha256`. These are lowercase-hex SHA-256 digests of the script's UTF-8 bytes. If `previous_size_bytes` equals `current_size_bytes` but the digests differ, the script was swapped for another of the same length.

The digest also ties an event to the live script: Ravi hashes the script now in place and compares the result with `current_sha256`. Both checks work on digests alone, because the activity never records the script itself.